**I'm new to this. We pushed a plugin out to all our developers who use Claude Code, and now my manager wants to know if it's worth keeping. Is there anything I can measure?**

Two things bear on that decision. For a plugin rolled out to your organization's Claude Code users, you can measure what the plugin costs in context and whether it's being used. For a look at individual skills, run this in a Claude Code session:

```
/skill-doctor
```

It shows what each installed skill costs in context and how often Claude has invoked it. For questions that span the whole organization, use the OpenTelemetry events. The developer portal is not the place for an internal rollout, since its figures are for directory listings.